A quality engineer has two worries about bringing an assistant into her work. She has no wish to learn a list of commands, and she does not want anything sent to a customer or changed in the plant's records while she is looking elsewhere.

The Claude for Manufacturing plugin, from Anthropic's claude-plugins-official repository, addresses both. Nothing has to be memorized. The user describes what is needed, and the matching skill picks up the request. If she needs a nonconformance written, she describes that in her own words.

On the second worry, the plugin's README says that every skill that would change something pauses first: "nothing is applied, sent, or written to your systems without your say-so." By that account, she approves a change before it happens. The approval gates are among the rules in the plugin's `shared/` folder that every skill links.